Parts went out of tolerance during the night shift, yet the machine data a manufacturing engineer pulled begins the following morning. The morning readings look normal, and he asks whether they are close enough to use.

Under the `inspection-to-capa` skill from Anthropic's Claude for Manufacturing plugin, they are not a substitute. If the sensor export is unavailable, or if it misses the event window (the period when the problem occurred), the skill tells Claude to say so. It adds: "Do not reason from adjacent data as if it were the event."

The engineer's analysis would state that the sensor export does not cover the night shift, and the morning readings would not stand in for it. The skill also has Claude list each source's coverage window in the evidence appendix, where that gap is visible.